The designer for a real estate agency's virtual tour site has two requests for the video calls between agents and buyers: the interface should open in dark colors, and agents working from their cars should be able to pick a tidy office picture as their backdrop.

Both are settings in `featuresOptions`, the part of the Zoom Video SDK UI Toolkit's session config that controls features. The `theme` option takes `enable` and a `defaultTheme`, which can be `'light'`, `'dark'`, `'blue'` or `'green'`. The `virtualBackground` option takes `enable` and a `virtualBackgrounds` array, where each object has a `url` for the image and a `displayName`. The Zoom plugin's pre-built video UI guide gives this shape:

```javascript
featuresOptions: {
  virtualBackground: {
    enable: true,
    virtualBackgrounds: [
      { url: '/bg1.jpg', displayName: 'Office' }
    ]
  },
  theme: {
    enable: true,
    defaultTheme: 'dark'            // 'light' | 'dark' | 'blue' | 'green'
  }
}
```